The Support contacts toggle in Claude Enterprise organization settings governs whether anyone in the organization is routed to Anthropic's human support team. Turning it off ends that routing for everyone: no one is sent to a human, and all users in the organization receive AI support only.